Before her team writes any code, Ingrid, an engineering lead at a logistics firm, must list the permissions their video-meeting app will ask for. A colleague suggests guessing one broad permission that covers everything.

The Meetings reference in the partner-built Zoom plugin (Anthropic's anthropics/knowledge-work-plugins repository) points the other way. It notes that scope names, the permission names in the Zoom API, are defined per operation and frequently use granular scope names. Its endpoint tables show only method, endpoint, summary and operation ID, so the scopes are not there to copy.

Its instruction reads: "Check the API Hub operation page for the exact scopes before implementation." Ingrid therefore lists each operation the app will call, such as `recordingGet` or `listDevices`, opens the Zoom API Hub page for each one, and records the exact scopes shown.